Ingrid is a field researcher who uses Claude Code over a patchy satellite connection, where a streamed response can go quiet for a long stretch. She asks how long Claude Code tolerates a silent stream and whether she can change that limit to suit her link.

Claude Code has a streaming idle watchdog, which watches for a stream that has gone idle, and its threshold defaults to 90 seconds. Version 2.1.84 made that threshold configurable by adding an environment variable:

```
CLAUDE_STREAM_IDLE_TIMEOUT_MS
```

Setting this variable in the environment where Claude Code runs replaces the default threshold with the chosen value. If Ingrid leaves it unset, the 90-second default applies. She needs Claude Code 2.1.84 or later for the variable to be available.